**Sometimes Claude asks before it reads my terminal in VS Code and sometimes it doesn't. What decides that?**

Your permission mode decides it, unless you have added a permission rule for terminal or tab access. The permission mode is the setting in the Claude Code VS Code extension that controls when Claude asks for approval.

In **Manual** or **Accept edits** mode, Claude asks by default. The prompt, titled **Allow reading this terminal text?**, shows you the text Claude would receive.

In **Auto**, **Plan**, or **Bypass permissions** mode, Claude might not ask before reading terminal commands or open tabs. One exception applies: if you have a `Read` deny rule, Claude asks before it reads your terminal. Terminal and tab lookup itself requires extension version 2.1.339 or later.